**I've defined several subagents. How can I tell which one Claude picked?**

Read the `subagent_type` field. In the Claude Agent SDK, Claude invokes a subagent (a separate agent instance for a focused subtask) by calling the Agent tool. That call shows up in the message stream as a `tool_use` block, and the block's input carries `subagent_type`, which tells you which subagent was invoked. In TypeScript you read it as `block.input.subagent_type`:

```typescript
if (block.type === "tool_use" && (block.name === "Task" || block.name === "Agent")) {
  console.log(`Subagent invoked: ${block.input.subagent_type}`);
}
```

Here `block` is one content block from `message.message.content`. The condition accepts `"Task"` as well as `"Agent"` because older SDK versions emitted `"Task"`. In Python, the equivalent read is `block.input.get('subagent_type')` on a `ToolUseBlock`.